# Reference card: turning off thinking on Claude Platform

**What it is.** A setting that makes Claude answer with no reasoning first. It saves time and tokens on short, routine tasks and reduces quality on multi-step ones. Only select models allow it.

**Product.** The Messages API supports it: send `thinking` to `/v1/messages` with `thinking.type` set to whichever value the model accepts. Managed Agents has no such option. Thinking is always on there, and the control to use is effort on the agent's model.

**`disabled`.** This is the value for Claude Opus 5 and Claude Haiku 5.5, valid on both only when effort is `high` or lower. The model does no thinking at any point in the turn. In the Python SDK:

```python
client = anthropic.Anthropic()

response = client.messages.create(
    model="claude-opus-5",
    max_tokens=1024,
    thinking={"type": "disabled"},
    messages=[{"role": "user", "content": "Translate to French: See you Monday."}],
)
```

**`between_tools`.** Claude Sonnet 5.5 uses this value, likewise capped at `high` effort. Up-front thinking is skipped, but progress updates still come through as thinking blocks.

**Other `thinking` fields.** With either value, `thinking` takes no additional field.

**Zero data retention.** Requests to `/v1/messages` with `thinking` are eligible. Restrictions apply to Covered Models.

**HIPAA.** The feature is eligible. Thinking titles are the exception: they aren't HIPAA eligible, and if a HIPAA-enabled organization sends the beta header `thinking-display-titles-2026-12-01`, the request is rejected with a 400 error.